An instructor preparing a coding workshop wants a worked example of a reply that runs out of room, so that students see truncation before they meet it in their own apps. The Claude Cookbook notebook "Sampling responses from Claude beyond the max tokens limit", published May 8, 2024, supplies one.

It uses the Anthropic Python SDK with the legacy model Claude Haiku 4.5 (`claude-haiku-4-5`) and sets `max_tokens=4096`, the cap on the reply's length. The prompt deliberately asks for more than that: five stories of at least 1000 words each, each about a different animal, placed in `<story_1>`, `<story_2>` and further tags.

In the notebook's recorded run, `print(message.stop_reason)` returned `max_tokens`, and the message cut out in the middle of the fifth story. The instructor can show students both signs together, the stop reason and the text that breaks off mid-sentence, by also printing `message.content[0].text`.